Kenji writes a document-automation client. His agent needs the text of one instruction file whose address it knows, and it also has to see which templates sit in a folder on a remote MCP server. So far he has hard-coded the template names.

SEP-2640, the MCP Skills Extension proposal created 2026-04-23, serves each file of a skill (a directory with a `SKILL.md`) as an MCP resource. Its illustrative, non-normative client-side Python wrappers include one call for each need:

```python
content = await client.read_skill_uri(
    "skill://acme/billing/refunds/SKILL.md")      # wraps resources/read, works regardless of enumeration
entries = await client.read_directory(
    "skill://pdf-processing/templates")           # wraps resources/directory/read
```

`read_skill_uri()` wraps `resources/read` and succeeds whether or not the skill was ever enumerated. `read_directory()` wraps `resources/directory/read`, which lists a directory's direct children. That method is optional, and Kenji's client may send it only to servers that declare the `directoryRead` capability setting.